Reading and replacing an organization's list of allowed IP addresses, known as its IP allowlist, can be done through Anthropic's Admin API. The capability is open to eligible organizations on Claude Enterprise and Claude Console, and it is a beta, with Anthropic warning that changes may come while the beta lasts. Anthropic's changelog of Dec 9, 2026 gives this read and replace capability the name IP Allowlist API.